A product manager at a software startup is drawing up a shortlist of AI models for a feature that will write code and call other systems. She would like to hear what another product leader valued when making a similar pick.

Stephen O'Brien leads the Product team at Tines, a workflow automation platform for security and IT teams, and he gave his view in Anthropic's case study on the company. "We love the Claude family of models—they've consistently topped the leaderboards, with particularly impressive capabilities in code authoring and tool use," he said. This is O'Brien's assessment of the family as a whole, and he singled out two strengths: code authoring and tool use. The case study adds that the deciding factor for Tines was a separate one, Claude's availability in Amazon Bedrock.